Which model should a brewery's batch-troubleshooting assistant use? Its chats follow a fermentation over weeks and outgrow the context window, and the company deploys on Microsoft Foundry (hosted on Azure). The developer wants old readings condensed without writing a summarizer.

The matching feature is threshold compaction, in which the API summarizes earlier context once input tokens hit a trigger. On the Azure-hosted Foundry deployment it is in beta, runs through the Messages API, and covers just seven models: Claude Opus 5.5, Claude Opus 5, Claude Opus 4.8, Claude Sonnet 5.6, Claude Sonnet 5.5, Claude Sonnet 5 and Claude Haiku 5.5.

After choosing from those seven, the developer sends the header `compact-2026-01-12` and puts a `compact_20260112` edit in `context_management.edits`. The trigger defaults to 150,000 input tokens and must be at least 50,000.